Inside a `user.define_outcome` event in Claude Managed Agents (beta), `rubric` is an object that supplies the markdown scoring criteria for the outcome. With `type` set to `"text"`, the markdown goes in `content`. With `type` set to `"file"`, a Files API ID goes in `file_id`. The two forms in Python, where `RUBRIC` is the markdown string and `rubric` is the result of a Files API upload:

```python
"rubric": {"type": "text", "content": RUBRIC},
# or:
"rubric": {"type": "file", "file_id": rubric.id},
```

Uploading through the Files API is the option for reusing a rubric across sessions.